**Q: Short-lived token, expires soon. Fine to let the agent note it in memory?**

No. Credentials, API keys and tokens should never go into a Claude Managed Agents memory store, the public beta feature that keeps text documents across sessions. Memory content is returned verbatim into future contexts, so a token written once is replayed into every later session that mounts the store, including sessions that have no use for it.

Secrets belong in a vault, as `environment_variable` credentials. Use memory for things like user preferences and project context. If the agent has already written the token down, delete that memory and redact the affected memory versions, which are the immutable snapshots recorded for each change.